# Support Reply: "Can I Reserve Part of the Budget for My Coordinator?"

Thanks for the question about your Claude Managed Agents (beta) multiagent session, where a coordinator on `claude-opus-5-6` delegates to workers on `claude-sonnet-5-6`, each in its own thread.

**Reserving a share is not possible.** A session budget is one cap that every thread in the session draws from, and per-thread caps do not exist. Consumption is priced thread by thread at the model that served it, so the coordinator's usage counts at the Claude Opus 5.6 price and the workers' usage at the Claude Sonnet 5.6 price, all against the same total. When setting the cap, remember that the amount is in cents: "500" means $5.

**The staggered stop you saw is expected.** You reported that two workers went quiet while a third kept going after the cap was reached. Threads pause independently, and one can pause while another finishes the request it already has in flight. Each pause shows up on the session stream as `session.thread_status_idle` with `stop_reason: budget_reached`.

**Your dashboard needs one more field.** It currently shows a thread as "working" on `session.thread_status_running`, which is correct, since that event means the thread started activity. It shows "ready" on every `session.thread_status_idle`, which hides a difference. An idle thread is either awaiting input or paused at the shared budget, and the event's `stop_reason` is what tells you which. That field has the same shape as `session.status_idle.stop_reason`, so the code that parses the session-level event can parse this one too.

**One precedence rule applies at the session level.** If the cap has been reached and a thread is waiting on `requires_action`, that waiting thread outranks the cap at the session level. To see which individual threads paused for budget, read the `stop_reason` on each thread's idle event.